After a network change, Aaliyah's setup script for Claude Code sessions stops producing any identity information. A teammate suggests switching off the checking so that sessions can start again.

The script is a wrapper in a Claude Code self-hosted environment (public beta on Team and Enterprise plans), and it calls the runner binary's `self-hosted-runner decode-token` subcommand. When that subcommand can't fetch the keys from Anthropic's JWKS endpoint, or can't verify the token, it prints the reason to stderr, prints no claims, and exits with code 1. Aaliyah should read stderr to learn which failure occurred, and her wrapper can detect it through the exit code.

The teammate's suggestion is the `--no-verify` flag. It is meant only for offline inspection where the JWKS endpoint, `https://api.anthropic.com/v1/code/.well-known/jwks.json`, is unreachable:

```bash
"$CLAUDE_RUNNER_CLAUDE_BIN" self-hosted-runner decode-token --no-verify
```

It doesn't belong in her wrapper's normal auth decision.